The agent's `skills` array (`Skills` in C# and Go) in Claude Managed Agents (beta) attaches pre-built Anthropic skills and uploaded custom skills, and it works alongside skills discovered in mounted GitHub repositories. A shared name removes nothing. When a repository skill has the same name as an attached skill, or as a skill from a second mounted repository, both stay available, and the agent receives each one with its own path.